The preview types `event_start` and `event_delta` make up event deltas, a beta feature of Claude Managed Agents for displaying an agent's reply while the model is still producing it. The `event_start` announces the type and `id` of an upcoming event, and `event_delta` events then supply its text in fragments. Both go only to a connection that has opted in. In the default mode, the session event stream delivers response text solely as a buffered `agent.message`, which is emitted after the model request behind it has completed.